**Claude Opus 5.6 and data retention**

Claude Opus 5.6, an Anthropic model with the ID `claude-opus-5-6`, requires data retention by default. Anthropic announced this in a changelog entry dated Dec 21, 2026, titled "Claude Opus 5.6 requires data retention by default." The requirement does not depend on where the model is accessed. It holds when a customer uses Claude Opus 5.6 directly from Anthropic, and it also holds when the customer reaches the model through a cloud provider.